**Message-history rewrites and preserved thinking**

Message-history rewrites break preserved thinking, the Claude API behavior that ties each `thinking` block to the conversation before it on models such as Claude Fable 5.2, Opus 5.5 and Sonnet 5.5. Four common rewrites count as edits to earlier turns: truncation, client-side compaction, old tool results trimmed later, and media dropped by a size cap. Each changes messages that the block's `signature` recorded. The reasoning after the edit point is then lost (`drop_block`) or the request fails (`error`).